Fitting a Zoom video frame into a Qt widget while keeping its proportions is done, in the partner-built Zoom plugin's SDK wrappers guide, with `Qt::KeepAspectRatio` and `Qt::SmoothTransformation`. Half the leftover width and height become the drawing offsets, which centers the picture:

```cpp
QImage scaled = m_currentFrame.scaled(
    size(), Qt::KeepAspectRatio, Qt::SmoothTransformation);
int x = (width() - scaled.width()) / 2;
int y = (height() - scaled.height()) / 2;
painter.drawImage(x, y, scaled);
```

This code runs with the mutex locked and only for a non-null frame, using a `QPainter` inside `QtVideoWidget::paintEvent`.